**Q: I'm trying to delete a federation issuer with the Anthropic Rust SDK, but `delete` doesn't seem to exist. Did I miss it?**

You didn't miss it: `client.organization().federation().issuers()` has no delete method. What it has is `archive(IssuerArchiveParams)`, which sends `POST /v1/organizations/federation_issuers/{federation_issuer_id}/archive` and returns a `FederationIssuer`. Three more methods return that type as well. `create(IssuerCreateParams)` sends `POST /v1/organizations/federation_issuers`, `retrieve(IssuerRetrieveParams)` sends `GET /v1/organizations/federation_issuers/{federation_issuer_id}`, and `update(IssuerUpdateParams)` sends `POST` to that same ID path. For an overview, `list(IssuerListParams)` sends `GET /v1/organizations/federation_issuers` and returns a `Page<FederationIssuer>`.